**Q: My admin says they uploaded an extension for Claude Desktop. Where do I get it?**

Install it from the extension directory in the Claude desktop app while signed in to claude.ai. Team and Enterprise organizations can upload their own desktop extensions, which are local MCP servers that run on your computer. The steps are:

1. Go to **Settings > Desktop app** and select **Manage** next to **Extensions**. If your **Settings** menu has an **Extensions** row, select that row instead.
2. Select **Browse extensions**.
3. Select the extension that your organization uploaded.
4. Select **Install**, then confirm.

If **Extensions** doesn't appear in settings, your organization may have turned extensions off, because doing that removes it from settings.